"Log sales calls to your CRM" is a 10-minute use case that Claude Academy lists for Claude in Chrome. It concerns logging sales calls to a CRM, a customer relationship management system, with Claude in Chrome. The tag on the listing is Sales, and its place is under "More ways to use Claude" at academy.claude.com/use-cases.